Two manual routes still take a channel out of Claude Tag when other removals are refused. The first is deleting the channel in Slack, which drops it from Claude Tag too. The second is removing it directly, which works only for a channel that has a setting preventing the Claude Tag API (beta, Claude Enterprise organizations only) from removing it. Any other manual removal fails while Claude Tag read-only mode is on.